An event-catering marketplace keeps an onboarding wiki for engineers who work in five languages. One recurring question is how to walk through all Claude Managed Agents sessions without writing a fetch-more loop.

Each of these Claude SDKs has an auto-paginating iterator for the beta Sessions API, which follows the `next_page` cursor automatically. Only the spelling changes:

- TypeScript: `for await (const session of client.beta.sessions.list())`
- Java: `client.beta().sessions().list().autoPager()`
- C#: `(await client.Beta.Sessions.List()).Paginate()`
- PHP: `$client->beta->sessions->list()->pagingEachItem()`
- Ruby: `client.beta.sessions.list.auto_paging_each`

The wiki entry should carry one warning that covers all five: these iterators go forward only. An engineer who needs an earlier page reads `prev_page` from the response and passes that value as the `page` parameter.